The multimodal crop tool recipe, published at https://platform.claude.com/cookbook/multimodal-crop-tool, gives developers a working tool definition to start from when Claude Sonnet 5.5 has to read complex images. It supports the recommended approach for dense charts and technical drawings: let the model crop the image, zoom in on it, or run code on it. Equipped this way, Claude Sonnet 5.5 reads such inputs markedly more accurately. Charts gain at every effort level (effort controls how much the model thinks), whereas technical drawings gain only from `high` effort up.